An IT administrator at a hospitality group wants a script that checks the account-wide setting for the company's Cisco and Polycom rooms in Zoom and changes it when needed. In the Zoom Conference Room Connector (CRC) API, as inventoried by the Zoom plugin in Anthropic's knowledge-work-plugins repository, this falls under the Account tag, which holds two operations on one path:

```
GET   /crc/managed_rooms/account_setting
PATCH /crc/managed_rooms/account_setting
```

The GET operation, `getCiscoPolycomRoomAccountSetting`, reads the Cisco/Polycom room account setting. The PATCH operation, `UpdateCiscoPolycomRoomAccountSetting`, updates it. Both paths sit under the base URL `https://api.zoom.us/v2`. Because scopes are defined per operation, the plugin's reference advises checking the Zoom API Hub operation page for the exact scopes before he implements either call.